"The AI investment firm", a guide by Anthropic, makes an argument about where people at investment firms spend their time. When Claude takes the first pass on routine, time-consuming work, the guide says, people can put more of their time into the decisions that determine returns and into carrying those decisions out. It gives two examples of such routine work: updating models after earnings, and reconciling positions and cash.